**Forum thread: "My batch ended, but I got 47 lines for 50 requests"**

**Question.** I send 50 prompts for board game taglines through the Message Batches API with the Anthropic C# SDK. I wait until `batch.ProcessingStatus` is `"ended"`, loop over `ResultsStreaming`, and print one line per item when `TryPickSucceeded` is true. Three lines are missing. Why?

**Accepted answer.** Reaching `"ended"` tells you the batch is done processing. Individual requests inside it can still have errored, been canceled or expired, and your loop stays silent about those. The outcome lives on each item's `Result` property, which offers four methods: `TryPickSucceeded`, `TryPickErrored`, `TryPickCanceled` and `TryPickExpired`. Give every one of them a branch:

```csharp
await foreach (var item in client.Messages.Batches.ResultsStreaming(batch.ID))
{
    if (item.Result.TryPickSucceeded(out var ok))
        foreach (var text in ok.Message.Content.Select(b => b.Value).OfType<TextBlock>())
            Console.WriteLine($"{item.CustomID}: {text.Text}");
    else if (item.Result.TryPickErrored(out var failed))
        Console.WriteLine($"{item.CustomID}: {failed.Error.Error.Type.Raw()}");
    else if (item.Result.TryPickCanceled(out _))
        Console.WriteLine($"{item.CustomID}: canceled");
    else if (item.Result.TryPickExpired(out _))
        Console.WriteLine($"{item.CustomID}: expired");
}
```

Each method works as an `if` condition and fills an `out` variable. In the first branch `ok.Message` is the response. In the second, `failed.Error.Error.Type.Raw()` gives you the error type; the doubled `Error` is correct.

**Follow-up from the asker.** Can I work out which prompts failed by counting positions?

**Reply.** No, since results can stream in any order. Notice that the success and error lines both start with `item.CustomID`, the label you set on each request at creation, such as `"req-1"`. Match on that label.